**Q: Tried pointing our Claude API federation issuer at a well-known shared platform's URL and the update was refused. Why?**

Look at the federation rules under that issuer. In the Claude API, the Update Federation Issuer endpoint (`POST /v1/organizations/federation_issuers/{federation_issuer_id}`) rejects a change of `issuer_url` to a well-known shared platform while any live rule under the issuer would not constrain tenant identity. A single such rule is enough to block the change. `issuer_url` is the value matched against the `iss` claim of incoming JWTs. Review each live rule backed by the issuer, make sure that every one constrains tenant identity, and then send the `issuer_url` update again.